**Who does what while Claude Tag read-only mode is on**

Responsibility for Claude Tag splits between two parties once read-only mode is active. The mode is an organization-level setting that limits manual changes in claude.ai and in Slack. The parties are the organization owners and the pipeline, meaning the scripts or Terraform configuration that call the Claude Tag API, which is in beta for Claude Enterprise organizations only.

**Organization owners look after the mode itself.** An owner turns it on, checks it and turns it off with **API / Terraform read-only mode** in claude.ai. The setting is on the **Advanced** tab of Claude Tag's **Slack** page (https://claude.ai/admin-settings/claude-tag/channels/slack?scopeTab=advanced). This duty can't be handed to the pipeline, since the API has no endpoint that reads or changes the mode.

**Owners also open the way for changes that neither side can make.** Disconnecting a Slack workspace is an example: the mode refuses it in claude.ai, and the API offers no endpoint for it. An owner has to turn the mode off first. From then until an owner turns it back on, the mode refuses nothing, so the same owner should be assigned to restore it.

**The pipeline sets values and watches Bundles.** A Claude Tag Bundle gives Claude access to things such as repositories, and the mode lets people make some Bundle changes. For each Bundle, the pipeline can compare these with what it set:

- repositories
- plugins
- credentials
- domains

The comparison catches some of the allowed Bundle changes, and it does not catch all of them.